**What the plugin-settings skill covers**

Within Anthropic's plugin-dev toolkit for Claude Code plugins, the plugin-settings skill goes beyond the format of the `.claude/plugin-name.local.md` settings file. It covers techniques for parsing that file in bash scripts with sed, awk and grep patterns. It explains temporarily active hooks, which rely on flag files and quick-exit. Atomic file updates, validation, gitignore and lifecycle management are also included. Its real-world examples come from two plugins, multi-agent-swarm and ralph-loop.